**Q: Is there a Code with Claude talk about making apps on Claude cheaper to run? I missed the event and would like to watch something practical.**

Yes. "Getting more out of the Claude Platform" is a Code with Claude session listed on claude.com with a recording, so you can watch it after the fact. Its description opens with three goals: "Cut cost, manage context, boost intelligence." The session sets out to show how to put Anthropic's latest platform capabilities to work toward those goals. Cost is therefore one of three themes, alongside managing an agent's context and raising its intelligence. The capabilities named in the description are prompt caching, tool search, programmatic tool calling, compaction and the advisor strategy.